A parent needs to sign a school trip permission slip that arrived as a PDF. She has never scanned her signature and isn't sure what she has to prepare.

She needs one thing first: an image file. The `/pdf-viewer:sign` command in the PDF Viewer plugin (from Anthropic's anthropics/knowledge-work-plugins repository) works by placing a picture of a signature on the page, so its first step is getting that picture. The command tells Claude to ask the user for a local file path to a PNG or JPG image of their signature or initials.

Since this parent has no such file, the command's fallback applies: Claude is to suggest that she create one and save it to a known path. Once it is saved, she gives Claude that path. The result is a visual signature only, not a certified or cryptographic one.